# Fill in the blanks: typed Claude responses in C# and PHP

Both snippets use JSON outputs, the structured outputs feature in which Claude's reply follows a schema, to read a meeting-room request with Claude Opus 5.6. Each has two gaps.

```csharp
using Anthropic;
using Anthropic.Models.Messages;
using Anthropic.Services;

var client = new AnthropicClient();
var response = await client.Messages.__A__(new MessageCreateParams
{
    Model = Model.ClaudeOpus5_6,
    MaxTokens = 1024,
    Messages = [new UserMessageParam { Content = "Extract: Lena needs room Atlas, with a projector." }],
});

if (response.Content.Select(block => block.__B__).OfType<RoomRequest>().FirstOrDefault() is { } request)
{
    Console.WriteLine(request);
}

public record RoomRequest
{
    public string Room { get; set; } = "";
    public bool Projector { get; set; }
}
```

```php
use Anthropic\Lib\Concerns\StructuredOutputModelTrait;
use Anthropic\Lib\Contracts\StructuredOutputModel;

$client = new Client();

class RoomRequest implements StructuredOutputModel
{
    use __C__;

    public string $room;
    public bool $projector;
}

$message = $client->messages->create(
    maxTokens: 1024,
    messages: [['role' => 'user', 'content' => 'Extract: Lena needs room Atlas, with a projector.']],
    model: 'claude-opus-5-6',
    outputConfig: ['format' => RoomRequest::class],
);

$request = $message->parsedOutput();
if ($request __D__ RoomRequest) {
    var_dump($request);
}
```

## Answers

**A is `Create<RoomRequest>`.** The generic overload takes a plain class or record as its type argument, and the C# SDK derives the JSON schema from that type and transforms it.

**B is `Parsed()`.** Every text block is parsed back into the type given to `Create<T>()`. The `OfType` filter keeps values of that type, and `is { } request` enters the branch only when a first match exists.

**C is `StructuredOutputModelTrait`.** A PHP schema class implements the `StructuredOutputModel` interface and also uses this trait. The schema comes from the PHP 8 types on the properties, here `string` and `bool`, and the SDK transforms it.

**D is `instanceof`.** A successful parse makes `parsedOutput()` return a `RoomRequest`, but a failed one leaves `null` or an error array, so the type is narrowed before fields are touched.